**Files and components that raise a plugin's reach**

A `monitors/monitors.json` file counts as a monitor, meaning a background command that stays running through a session. At the plugin's root, `.lsp.json` counts as a Language Server Protocol server, and any file inside `workflows/` counts as a workflow, a script that Claude Code can run. Hooks of every type, even URL-posting ones, and settings the plugin applies to the member's app belong in the same group. When a version declares one of these and is not already `remote`, the Claude Enterprise Plugins API sets its `reach` field to `privileged`.